Passengers at a ferry terminal kiosk ask about departures while a queue forms behind them. The developer has kept thinking off, with a prompt line that says "Never think, just respond," and she is now moving the kiosk to Claude Sonnet 5.5.

On the Claude API, an integration that runs with thinking off should switch to this setting, which runs Claude Sonnet 5.5 without up-front thinking:

```text
thinking: {"type": "between_tools"}
```

It is the model's lowest thinking setting. It's accepted only when effort, the main control for how much the model thinks, is `high` or below, and `xhigh` or `max` returns a 400 error.

The "never think" line should be deleted. With `between_tools`, instructions telling Claude Sonnet 5.5 not to think make it more likely to write internal XML tags in its visible output, where passengers would see them.